**Going deeper after a quick corporate-legal setup**

Someone who chose the short setup and later wants to answer everything does not have to stay on defaults. The complete interview can be started whenever convenient with this command:

```
/corporate-legal:cold-start-interview --full
```

If only one part needs new answers, a narrower command redoes just that part:

```
/corporate-legal:cold-start-interview --redo <section>
```

Both commands invoke the cold-start-interview skill, which handles setup for the corporate-legal plugin in Anthropic's GitHub repository anthropics/claude-for-legal.